Hoping to save typing, a contractor configuring the Claude Office add-in for a publishing house tries to match several labels by the first characters of their IDs. The `access_policies` grammar doesn't allow it.

An identifier, the part of a resource that picks out documents, has a type and exactly one operator. The types are `mip_label_guid` (a Microsoft Purview sensitivity label's GUID), `mip_label_name` (its display name) and `file_path`. The operators are `equals`, `startsWith`, `endsWith` and `exists`, a boolean where `false` means unlabeled and `true` means any label.

Each type accepts only some of them. `mip_label_guid` supports only `equals`, compared case-insensitively, and `exists`. `file_path` supports only `equals` and `startsWith`. `endsWith` works only for `mip_label_name`. The contractor therefore lists each GUID in full:

```json
"identifiers": [
  { "type": "mip_label_guid", "equals": "<general-guid>" },
  { "type": "mip_label_guid", "equals": "<public-guid>" }
]
```